**Key takeaway of "Run it twice"**

"Run it twice", lesson 38 of the Claude Academy course AI Fluency for Scientists (beta), ends with a rule that applies to any AI result: run the same test twice before believing a change. A gain that is no bigger than the difference between those two runs is not a gain.